**Containment of component paths in Claude Code plugins**

Containment is the rule that every component path in a Claude Code plugin manifest must resolve inside the plugin root. A path that lands outside it, most often because it contains `..`, doesn't load. The `/plugin` **Errors** tab then shows `<component> path escapes plugin directory: <path>`, and for a `..` path `claude plugin validate` reports `Path contains ".." which could be a path traversal attempt`. On an `mcpServers` or `lspServers` file, `path not read` signals a path that is absolute or contains `..`.